A sales assistant product lets an agent update deals in a customer's CRM through tools on an MCP server that requires a login. The developer has been sketching a background job to renew expiring access tokens, and she doesn't want to maintain it.

Claude Managed Agents (beta) handles this with vaults. A vault holds stored OAuth credentials, and a session, the running instance of an agent, can reference it. When an agent's MCP tools require authentication, pass `vault_ids` at session creation. Anthropic manages token refresh on the developer's behalf, which makes the renewal job unnecessary.

Once the vault is created and the CRM credentials are registered in it, the Python SDK call is:

```python
vault_session = client.beta.sessions.create(
    agent=agent.id,
    environment_id=environment.id,
    vault_ids=[vault.id],
)
```

The guide "Authenticate with vaults" explains how to create vaults and register credentials.